Yesterday a game developer turned Claude's effort up to the highest level to chase a stubborn physics bug in the Code tab of Claude Desktop. This morning she opened a fresh session and found the level no longer at the top, and she suspects that her preference failed to save.

Nothing is broken. Claude Desktop v2.16120.0 (2026-09-29) changed Max effort to apply to the current session only, matching how the Claude Code CLI treats it, so new sessions no longer start at Max. When another problem calls for it, she picks Max again in that session. The release also fixed a related bug, in which changing the effort level in an open session also changed which model new sessions start on.